# Reviewer Briefing: Checking the Layout of the Three Statement Tabs

Agents in Anthropic's anthropics/financial-services repository draft work for review by a qualified professional. For a model built with the 3-statement-model skill of the model-builder plugin, the skill's formatting reference gives a reviewer these layout points to confirm.

**Headers and numbers.** Each header should be bold with a bottom border and have a units row beneath it, such as $ millions or %. A minus sign is a departure from the standard, since negatives belong in parentheses. Per-share amounts show 2 decimals, large currency figures show none and percentages show 1.

**Lines.** Historical and projected columns should be split by a thin vertical border. Section totals, Total Assets being one, are followed by a thick bottom border. Grand totals have a double bottom border and subtotals a single one.

**Bold rows named for each tab.**

| Tab | Rows |
|---|---|
| Cash Flow Statement | Cash Generated from Operations Before Working Capital Changes; Total Working Capital Changes; Net Cash Generated from Operations; Net Cash Flow from Investing Activities; Net Cash Flow from Financing Activities; Closing Cash Balance |
| Income Statement (P&L) | Gross Revenue; Total Cost of Revenue; Gross Profit; Total SG&A; EBITDA; EBIT; EBT; Net Profit After Tax |
| Balance Sheet | Total Current Assets; Total Non-Current Assets; Total Other Assets; Total Assets; Total Current Liabilities; Total Non-Current Liabilities; Total Equity; Total Liabilities and Equity |

The table is not exhaustive, so other totals, subtotals and summary calculations should be bold too.